**Temporary causes of a Claude card decline**

Some declines on payments to Anthropic for Claude come from short-lived technical issues or network disruptions. These problems may clear up without any action from the customer, although that is not guaranteed. For this reason, waiting and then submitting the same transaction again can be worth trying. Someone who has a second payment method available has another way to retry: completing the purchase with that method instead.